**Can I detect at runtime which thinking modes a Claude model supports?**

*I maintain a router across many models and don't want a hardcoded table.*

Yes. The Models API exposes this at `capabilities.thinking.types`, which tells you about the values that a model supports for `thinking.type` in Messages API requests. Look at each key on its own, and don't infer one from another.

Treat the result as a first check only, because a value shown as supported can still be refused for a different reason. The effort level is one such reason. Claude Opus 5, for example, accepts `"disabled"` at `low`, `medium` and `high` effort but returns a 400 error for it at `xhigh` or `max`. Your router should therefore still handle a 400 response.